`mcp_oauth` credentials in Claude Managed Agents (beta) hold OAuth tokens for an MCP server in a vault, but the first access token and refresh token come from you. The way to obtain them depends on the MCP server, so consult that server's own documentation. After you save the tokens in the credential, along with a `refresh` block, Anthropic takes over and auto-refreshes them through the URL in `refresh.token_endpoint`.